Keiko, a marketing coordinator, mentions Claude in a campaign channel shared across her company's Slack Enterprise Grid workspaces. She gets a notice that only she can see:

> Claude couldn't check your Slack workspace right now. Please try again in a moment. If this keeps happening, ask an admin of your workspace.

Before acting in a Grid-shared channel, Claude Tag checks which workspaces the sender belongs to. This notice means Claude couldn't finish that check. It differs from "Claude can't work with you in this conversation", which appears when Claude couldn't confirm the sender's workspace belongs to the right Claude organization.

Keiko should first try again. If the notice repeats and the Claude app isn't installed for the entire Slack organization, a Slack Org Owner or Org Admin should install it across the Grid.